**Q: Our admin says she turned on self-export for our Claude org, but I can't find it anywhere in the iPhone app. What am I missing?**

You're on a platform that doesn't offer it. Exports aren't available in Claude for iOS or Claude for Android. The setting your admin means is "Allow members to export their own data," and once it's on, members export from Settings > Privacy in Claude on the web or in Claude Desktop.

Switch to a browser or the desktop app and open Settings > Privacy. On the web, the page is at https://claude.ai/settings/data-privacy-controls. The export you get covers your own chats.